**Showing users which widget copy is current**

When Claude calls an MCP App's tool more than once, a user may see several copies of the same widget and needs to tell the outdated ones from the newest. An outdated copy should switch its buttons off and carry a banner that points to the latest instance. The TypeScript below toggles a `superseded` CSS class, labels a badge "Superseded" or "Live", and disables a button, all driven by the `superseded` flag. These lines belong in the widget's render function.

```ts
card.classList.toggle("superseded", superseded);
badge.textContent = superseded ? "Superseded" : "Live";
addButton.disabled = superseded;
```